**Briefing: who makes Crossword Puzzle Maker and what it contains**

*Product.* Crossword Puzzle Maker, a plugin in the Claude marketplace. It lets a user ask Claude for a crossword on a topic, from a list of words or about a person, and returns a sheet to print.

*Developer.* Pagespool.

*Developer tier.* Verified. In the Claude marketplace, this label marks plugins from developers whose identity has been verified by Anthropic.

*Components.* The plugin ships with two parts:

- "Pagespool for genxword", which connects to api.pagespool.com.
- "crossword-puzzle-maker", whose description says when it should be used.

*When the second component applies.* The description of crossword-puzzle-maker says to use it when someone wants a crossword puzzle to print. It names four kinds of source material for the puzzle: a list of words, a topic, a vocabulary unit, or facts about a person. It then gives examples of the occasions such a puzzle might serve, among them a worksheet for a class, practice for a language and a birthday.

*Point to note.* Of the two components, "Pagespool for genxword" is the one listed with a network address, api.pagespool.com, while crossword-puzzle-maker is the one listed with guidance on the situations it is for.